**How an ABC Legal employee builds a Claude Managed Agent**

ABC Legal, a legal document delivery company in the U.S., lets employees build agents without writing software. The process rests on a starter kit that CTO Brandon Fuller spent a week creating.

1. **Clone the repo.** The kit's two templates are stored in dedicated git repositories.
2. **Copy a template.** The event-driven template is for agents that begin the moment something happens, for example a new job arriving or a document returning from a court. The scheduled template is for agents on an hourly, daily or weekly timer.
3. **Describe the job to Claude Code.** It returns the config, prompt, credential store and memory. The agent has its own folder holding a JSON config file, a Markdown system prompt, deployment scripts and operational documentation.
4. **Open a pull request.** An agent's prompt, tool list, schedule, credentials and memory are configuration files in git, and none of them changes without an approved pull request. That rule supplies version history, code review, rollback and an audit trail.
5. **Merge into the main branch.** The merge deploys the agent automatically.

**An example.** According to Anthropic's August 2026 customer story, an account manager who had never automated anything built the EvidenceChain™ Delivery Agent in about an hour by describing it to Claude Code. EvidenceChain.com is ABC Legal's proprietary site where courts, plaintiffs and defendants look up records of service completed in the field, and one customer wanted specific records from it on an ongoing basis. What had been a weekly manual chore now runs daily: the agent pulls a database report of matching jobs, fetches each PDF with a browser built into the Managed Agent, and delivers it to the customer's FTP server.